**Framer plugin for Claude: which tools, and how many?**

There are nine. The Framer plugin, which lets you design, update and publish Framer websites from a chat with Claude, shows these tools on its Claude marketplace listing on claude.com, in this order:

```
exec
open_project
read_docs
view_image
list_workspaces
list_projects
create_upload_url
create_project
submit_feedback
```

Three of the names refer to projects: `open_project`, `list_projects` and `create_project`. Two begin with "list" (`list_workspaces` and `list_projects`) and two begin with "create" (`create_upload_url` and `create_project`). The remaining tools are `exec`, `read_docs`, `view_image` and `submit_feedback`.